# Worked Example: Three Days of Claude Cache Creation and Web Searches

Suppose that today is 2025-03-10 in UTC and you want daily totals for the previous three days from the Messages Usage API, part of the Claude Usage & Cost Admin API. All figures below are illustrative.

**Step 1: derive the parameters.** The endpoint is `usage_report/messages` under `https://api.anthropic.com/v1/organizations`. With N equal to 3, `ending_at` is the start of today in UTC, `starting_at` is three days earlier, `bucket_width` is one day, and `limit` equals N. The timestamps follow the format `%Y-%m-%dT%H:%M:%SZ`.

```python
params = {
    "starting_at": "2025-03-07T00:00:00Z",
    "ending_at": "2025-03-10T00:00:00Z",
    "bucket_width": "1d",
    "limit": 3,
}
```

**Step 2: read a bucket.** The response carries a `data` list of buckets, each a fixed interval of aggregated usage with its own `starting_at` and `results`. Imagine that the first one, trimmed to the relevant fields, looks like this:

```python
bucket = {
    "starting_at": "2025-03-07T00:00:00Z",
    "results": [
        {
            "cache_creation": {
                "ephemeral_1h_input_tokens": 4000,
                "ephemeral_5m_input_tokens": 1500,
            },
            "server_tool_use": {"web_search_requests": 12},
        },
        {
            "cache_creation": {
                "ephemeral_1h_input_tokens": 0,
                "ephemeral_5m_input_tokens": 2500,
            },
            "server_tool_use": {"web_search_requests": 3},
        },
    ],
}
```

**Step 3: add within each entry.** Total cache creation, meaning tokens cached for reuse, is the sum of the two `ephemeral_` fields. The first entry gives 4,000 + 1,500 = 5,500, and the second gives 0 + 2,500 = 2,500.

**Step 4: add across entries.** A bucket's figure covers everything in `results`, so March 7 shows 5,500 + 2,500 = 8,000 cache creation tokens. Web searches, read from `server_tool_use.web_search_requests`, come to 12 + 3 = 15. Repeat steps 3 and 4 for the remaining buckets.